**Migration memo: the nightly report job moves from Bun to Node.js 24**

The job generates reports through the Claude API with the Anthropic TypeScript SDK, and its traffic leaves through a local proxy. Two parts of the client setup are affected by the move.

**Proxy: must change.** The SDK configures proxies through `fetchOptions`, using options that belong to the runtime. Under Bun, a URL string in the `proxy` key was enough:

```typescript
const client = new Anthropic({
  fetchOptions: { proxy: "http://localhost:8888" }
});
```

Node.js takes an `undici.ProxyAgent` in the `dispatcher` key instead. Add the dependency with `npm install undici@7` and keep it on that major version, because on Node.js 22 and 24 the `ProxyAgent` of `undici` 8 doesn't work with the built-in `fetch` that the SDK calls.

**Logger: our choice.** The Node.js deployment collects pino output, so the job now passes a pino child logger through the `logger` option. Had the team preferred winston, bunyan, consola, signale or @std/log, the SDK supports those as well, along with most other logging libraries.

**New setup**

```typescript
import * as undici from "undici";
import pino from "pino";

const logger = pino({ level: "debug" });
const proxyAgent = new undici.ProxyAgent("http://localhost:8888");

const client = new Anthropic({
  fetchOptions: { dispatcher: proxyAgent },
  logger: logger.child({ name: "Anthropic" }),
  logLevel: "debug"
});
```

**What operators will notice.** How much detail a log line holds depends on the logger in use. Pino outputs the SDK's message text alone, so headers and bodies are absent from the job's debug logs after this change. That is expected and is not a sign of a proxy fault.